**Omitting `version` from a Claude Code plugin**

Leaving `version` out makes users of a Claude Code marketplace plugin track the maintainer's commits rather than a version string. The field must be absent in both places Claude Code reads it: the plugin's `plugin.json` and its entry in `marketplace.json`. An entry with no version looks like this:

```json
{ "name": "code-formatter", "source": { "source": "github", "repo": "your-org/code-formatter", "ref": "latest" } }
```

The behavior holds for installs other than an in-place load from a local-path marketplace or an install from a `command` source.